**Do not treat the first block as reasoning**

Code that always reads the first content block of a Claude API response as reasoning rests on an unsafe assumption. With adaptive thinking in a tool loop, `claude-opus-5-6` may see an obvious next move and go ahead without thinking, so the response has no reasoning in it at all. Position is only reliable in one direction: if reasoning is present, it comes first. The element that may be missing is the thinking block, identified by the block type `thinking`.